While commuting, the founder of a language-tutoring app adds the company's connector on a phone and sees no offer to create an account. A colleague at a desk saw one that morning.

The place where a person connects matters for sign-up from your connector, part of signing in with Claude, which is a Beta Service. The **Continue with Claude** dialog box isn't displayed in Claude for iOS or Claude for Android, so the phone result is expected and doesn't point to a bug in the tutoring server.

Plugins are a second case. A plugin is a bundle of connectors and tools. When a person adds one that includes the tutoring connector along with others, Claude shows no dialog box at that moment. It can still appear later, during the plugin's setup.